The URL vision request in the Claude API TypeScript SDK asks the model to describe an image that lives at a web address. It consists of one user message whose `content` array has an image block with a `url` source followed by a text block holding the instruction. Here is the complete call for `claude-opus-5-6`:

```typescript
const response = await client.messages.create({
  model: "claude-opus-5-6",
  max_tokens: 16000,
  messages: [
    {
      role: "user",
      content: [
        {
          type: "image",
          source: { type: "url", url: "https://example.com/image.png" },
        },
        { type: "text", text: "Describe this image" },
      ],
    },
  ],
});
```